**My TypeScript input types say `repeat` is a number, so I can skip checking it in `key`, correct?**

Check it anyway. In the beta computer toolset of the Claude Python and TypeScript SDKs, you shouldn't rely on the SDK to check a call's input, and it sets no limit on `duration`, `repeat`, or `scroll_amount`. Your driver validates the fields it uses and refuses what it can't run with `ToolError`: throw it in TypeScript, raise it in Python. Claude reads the message and can send a corrected call.

```typescript
import { ToolError } from "@anthropic-ai/sdk/helpers/beta/toolsets";

function checkRepeat(repeat: number): void {
  if (repeat > 50) {
    throw new ToolError(`repeat ${repeat} is too large; use 50 or fewer`);
  }
}
```

Call it as `checkRepeat(input.repeat ?? 1)` inside your `key` method. The limit of 50 is an example value that you pick for your desktop.